Claude Opus 4.6 can be reached through six platforms. The first is the Claude API. Amazon Bedrock (bedrock-runtime) and Claude Platform on AWS are the two routes on AWS. Claude Models on Google Cloud appears twice, once as a Google managed offering and once as an Anthropic managed offering. Microsoft Foundry completes the list. The model is offered on these platforms with a status of Active (legacy).